**What comes back to my redirect URI after someone signs in with Claude?**

*I'm wiring up the callback route for Sign in with Claude. What should I expect in the URL?*

Once the user approves your app, `auth.claude.com` sends their browser to your redirect URI with three query parameters: `code` (a one-time authorization code), `iss` (the issuer of the sign-in) and `state` (the random value your back end sent when the sign-in started).

```text
https://app.example.com/claude/callback?code=AUTH_CODE&iss=https%3A%2F%2Fidentity.anthropic.com%2Fusers&state=RANDOM_STATE
```

A user who declines comes back without a code. That redirect has `error=access_denied` and an `error_description`, and it still includes `iss` and `state`:

```text
https://app.example.com/claude/callback?error=access_denied&error_description=the+user+declined+the+request&iss=https%3A%2F%2Fidentity.anthropic.com%2Fusers&state=RANDOM_STATE
```

Signing in with Claude is a Beta Service, so endpoints and parameters can change during the beta.